An online bike shop's order-confirmation script sends mail over port 465. A developer reused that number when adding alert emails to the server behind the shop's inventory agents, and the server no longer starts.

The cause is a rule in self-hosted Claude Managed Agents: setting `mail.port` to `465` keeps the server from starting. It connects to the SMTP server, which delivers its risk detection alerts, only with STARTTLS.

The repair is to remove the line so that the default of `587` applies, or to state that value in the settings file:

```yaml
mail:
  host: smtp.example.com
  port: 587
  from: cma-server@example.com
  recipients:
    - alerts@example.com
```

He should confirm that the shop's SMTP server offers STARTTLS with a certificate that the agent server trusts. After a restart, the startup log line `risk detection digest email: on` shows that the email settings are in use.